One connector and two skills make up the Claude marketplace plugin for merchants who run a Redo store. The connector's address is `mcp.getredo.com`. Of the skills, one deals with handling returns and is named `redo-process-return`, while the other deals with store figures and reports and is named `redo-analytics`. Both the connector and the plugin that bundles these pieces go by the name Redo.